# Questions and answers: what the ELA teacher plan must carry

Anthropic's `k12-lesson-differentiation` skill produces one teacher-facing plan and three student materials, one for each tier. These answers come from its English language arts (ELA) rules.

**Are tier assignments permanent?**
No. Rule R5 requires flexible-grouping language in the plan, which bases assignments on the current lesson's evidence. The plan must say explicitly that formative check results can revise them, and static reading-level tracks are excluded.

**What guidance on student errors is included?**
Each tier gets its own notes, made up of common errors for that tier, a teacher prompt, and a signal for pulling a small group. The errors concern comprehension in reading and craft or structure in writing.

**Do a teacher's own supports use up the scaffold cap?**
They do not. The cap on scaffolds per task counts only embedded ones printed on every task: organizers, sentence supports and annotation cues. Read-aloud permission, conferring prompts and manipulatives are teacher-side and uncounted. A vocabulary box or sentence supports at the top of the page are header-level and also uncounted.

**What happens when a student truly cannot access the text?**
Rule R6 has the plan flag this as a separate ELD consideration, for example when language status is the cause, and not as a standard tier. Simplifying sentences or shortening the text into a "below-level version" is forbidden. Writing prompts likewise stay the same across tiers by default, with variation only in the number of required examples or the structural support.

**Must the plan mention the closing prompt?**
Yes. All three student materials end with one open-ended or reflective prompt, stored as `shared.reflect_prompt`. The plan names it in each tier's **Worksheet tasks** line, and a printed task missing from the plan is a failure.